Priya maintains a Claude Code plugin that three of her client projects use, and each project needs slightly different options. She wants a place to keep those choices per project instead of hard-coding them. Anthropic's plugin-dev toolkit, a set of skills for building Claude Code plugins, has a skill for this called plugin-settings. It teaches the `.claude/plugin-name.local.md` pattern for configuration. The file has two parts: YAML frontmatter at the top, followed by a markdown body. The toolkit's README lists three reasons to reach for this skill: making plugins configurable, storing per-project state, and implementing user preferences. Priya's need is per-project configuration, so she can give each client project its own `.local.md` file under `.claude/`.